An Agent Skill, which is a folder containing a SKILL.md file of Markdown instructions for Claude, can be created by describing it. The user says what they want, and according to Anthropic, Claude does three things: it generates the folder structure, it formats the SKILL.md file, and it bundles the user's resources. The user starts from a description and does not have to lay out the files by hand.